**Loading the Zoom web SDK from `jssdk.zoomus.cn`**

An app that should fetch the Zoom Meeting SDK for Web from the China CDN uses the host `jssdk.zoomus.cn`, and it has to declare that location ahead of the `preLoadWasm()` call. The partner-built Zoom plugin's zoom-meeting-sdk-web skill handles this in one line, giving a versioned library URL as the first argument and `'/av'` as the second. The method that takes them is `ZoomMtg.setZoomJSLib`.

```javascript
ZoomMtg.setZoomJSLib('https://jssdk.zoomus.cn/{VERSION}/lib', '/av');
ZoomMtg.preLoadWasm();
```